Code written for Claude Sonnet 3.7 or Claude Sonnet 4 that branches on why a response ended needs one more branch before it runs against Claude Sonnet 5.6. The case to cover is a response that runs into the context window limit. In the Messages API, Claude Sonnet 5.6 stops at that point and reports the stop reason `model_context_window_exceeded`, so that is the exact string for the new branch to match.